**Verification Portal entry for Claude API organizations**

The Verification Portal is opened differently depending on where your organization is. For an organization on the Claude API, the admin signs in at https://portal.anthropic.com/programs/platform-terms and picks the organization. The goal is to accept the **Platform Zero Data Retention terms** under **Programs**, a step in offering zero data retention (ZDR) to your own customers. Amazon Bedrock users don't begin at that address; they start in AWS.